**Q: Flags for `setup init` in MCP Tunnels? Also, how do I make it rotate the tunnel token?**

`setup init`, the provisioning subcommand of the MCP Tunnels (private beta) setup binary, has two required inputs. `--api-url` is the Anthropic API base URL and is also read from `API_URL`. `--api-token` is an API token with tunnel scope and is also read from `API_TOKEN`.

The optional flags are these:

- `--output` takes `dir:/path` or `k8s-secret:NAME` and defaults to `k8s-secret:mcp-gateway`.
- `--cert-duration` sets the server certificate's validity and defaults to `2160h` (90 days).
- `--token-version` is a change-detection string with no default.

Giving `--token-version` a new value triggers tunnel token rotation. With Docker Compose, increment it in `docker-compose.yaml`, re-run setup with a fresh API token, and revoke that API token afterward.